`prepare_for_llm(text, max_tokens=180000)` is the truncation step in the Python code of the Claude Cookbook guide "Summarization with Claude". It slices a document string so that it fits within a token limit before being sent to Claude. The function does not count tokens. It multiplies `max_tokens` by 4 on the assumption that a token averages 4 characters, so the limit is approximate. Any text past the cutoff is dropped and never reaches the prompt.

```python
def prepare_for_llm(text, max_tokens=180000):
    # Truncate text to fit within token limit (approximate)
    return text[: max_tokens * 4]  # Assuming average of 4 characters per token
```